# Briefing: limits and spending controls in Claude Managed Agents

The figures here are those given in the CMA API reference of Anthropic's launch-your-agent skill, which was refreshed against the live docs on 2026-09-21.

**Rate limits.** Each organization may make 300 creates and 1,200 reads per minute.

**Scheduled deployments.** The ceiling is 1,000 per organization. Their schedules are 5-field POSIX cron expressions with minute granularity, set in an IANA timezone and observing wall-clock daylight saving time.

**Memory stores.** A single memory can be up to 100kB, a store can hold 10,000 memories, and a session can attach 8 stores. Stores are `read_write` unless set otherwise, so the agent can build up state across runs. `read_only` is reserved for reference material the agent shouldn't change.

**Measuring cost.** `GET /v1/sessions/:id` reports `usage`: input, output and cache tokens, `list_cost` in whole cents, and `active_seconds`.

**Capping cost.** A session can be given a hard cap, but only when it is created:

```json
"budget":{"type":"limit","max_list_cost":{"amount":"200","currency":"USD"}}
```

The `amount` string counts whole US cents, so this cap is $2.00. Spending is priced at public list rates, and the request in flight can carry the total past the cap.

**Reaching the cap.** The session goes idle with `stop_reason: budget_reached`. Two requests to `POST /v1/sessions/$SESSION_ID` resume it: one with a higher `max_list_cost`, or one with `{"budget": null}`. Removing the budget is one-way.

**Hygiene.** The reference advises archiving sessions that are finished and never leaving one `running`.